The Zoom classic OAuth scope `phone:write:admin` is associated with APIs that control outbound calling and call blocking. According to the Zoom plugin for Claude (anthropics/knowledge-work-plugins), it covers updating outbound calling countries or regions and outbound calling exception rules at four levels: account, site, common area and user. Its blocking APIs include "Create a blocked list", "Update a blocked list", the APIs that manage an account's inbound block rules, and "Mark a phone number as blocked for all extensions".